**Q: What do you actually get with "HIPAA-ready" Claude Enterprise, and how do I know if we need it?**

The HIPAA-ready offering for Claude Enterprise plans has three parts: a Business Associate Agreement (BAA), functionality, and safeguards, all designed to support your organization's HIPAA compliance requirements. The test for whether you need it is a single question: will your organization be processing protected health information (PHI) through Claude? If the answer is yes, you need the HIPAA-ready offering with a BAA. It is limited to Enterprise plans, self-serve or sales-assisted. Be aware that the BAA doesn't cover every Claude feature, and PHI should go only through the features that it does cover.